**Our `post-session` hook commits leftover changes after each Claude Code session on a self-hosted runner. Are those commits signed like the ones Claude makes?**

Yes, provided the runner is on v2.1.280 or later and was started with `--configure-git`, the flag that has it write git identity and commit-signing config. Under those conditions, a commit made from a `checkout` or `post-session` lifecycle hook is signed as the session too.

There is one difference from commits made during the session: hook commits don't get the `Co-authored-by:` trailer that names the session's creator. A signed hook commit with no co-author line is therefore expected behavior. This applies to Claude Code self-hosted environments, which are in public beta on Team and Enterprise plans.